An organization role is something every member holds exactly one of, in both kinds of Claude organization. Examples in a Claude Console organization, which builds with the Claude API, include admin and developer, and members there also have a role in each workspace they can use. Examples in a Claude Enterprise organization, which uses apps such as claude.ai, include primary owner, organization owner, and user.